**I came across something called Paperform while browsing add-ons for Claude. What is it supposed to do?**

Paperform is a plugin listed in the Claude marketplace, at claude.com/marketplace/plugins/paperform. Its listing opens with the line "Create beautiful forms that do more," and then names what that covers. According to the listing, users can create forms, take payments and bookings, get documents signed, automate what happens next and analyse the responses. The described scope therefore runs from building a form through to reviewing what people submitted. The listing page has an "Add to Claude" button for adding the plugin.